**Filling in a feature matrix for my team. For Claude Managed Agents I need three cells: release status, platforms, required header.**

The release status is beta. The supported platforms are the Claude API and Claude Platform on AWS, and the feature is in beta on both, so neither platform gets a different entry in the status column. The required beta header is `managed-agents-2026-04-01`. If a teammate asks what that last cell means, beta headers are how you access experimental features and new model capabilities before they become part of the standard API, and this value is the one that Managed Agents requires.